Keep-alive requests are usually the cheaper way to carry a Claude prompt cache entry across a 5-60 minute gap on Claude Fable 5.2, Claude Fable 5.1 and their Mythos counterparts. A keep-alive is a request sent while idle to refresh an entry on the default 5-minute TTL (time-to-live). At these models' prices it beats paying the 2x write price of the 1-hour TTL. The exception is a workload whose pauses regularly approach an hour.